Search sits at the bottom of the sidebar in the new look in Claude, the beta layout for the web and Claude Desktop that is rolling out gradually on Free, Pro, Max and Ultra plans. A keyboard shortcut opens it as well. The shortcut is Cmd+K, and on Windows and Linux it is Ctrl+K.